**The tool-use agent loop on the Messages API**

A tool-use agent loop on the Claude Messages API appends each response's `content` to `messages` as an assistant message, gathers its `tool_use` blocks, runs those tools, and returns all results in one user message of `tool_result` blocks. The Python loop in the Claude Cookbook cost optimization guide (August 9, 2026) ends when a terminal decision tool is called, when no tool is called, or at `max_turns` (default 6). `TERMINAL` holds the decision tools, and `execute_tool` is the application's own tool runner.

```python
for turns in range(1, max_turns + 1):
    r = client.messages.create(
        model=model, max_tokens=4096, system=system, tools=TOOLS, messages=messages
    )
    messages.append({"role": "assistant", "content": r.content})
    calls = [b for b in r.content if b.type == "tool_use"]
    for tu in calls:
        if tu.name in TERMINAL:
            verdict = TERMINAL[tu.name]
    if verdict or not calls:
        break
    messages.append({
        "role": "user",
        "content": [
            {"type": "tool_result", "tool_use_id": tu.id,
             "content": execute_tool(tu.name, tu.input)}
            for tu in calls
        ],
    })
```